Dana works in a large repository built with Bazel 8. After updating her coding assistant, she sees a pattern: she builds, Claude builds, she builds again, and Bazel redoes the work each time they trade places.

The relevant change is in Claude Code 2.1.347. That release added a check that refuses to `rm` your home folder, the whole disk or a top-level system folder, and it changed Claude's `PATH` for that check. Bazel 8 or earlier may then rebuild as you and Claude take turns.

The fix is to set both of these options in Bazel's config, with your own `PATH` value in place of the placeholder:

```
--action_env=PATH=<your PATH>
--host_action_env=PATH=<your PATH>
```

Dana needs these settings only because she sees the rebuilds and runs Bazel 8 or earlier.